`~/.claude/stats-cache.json` holds the aggregated token and cost counts that Claude Code's `/usage` command shows, so deleting the file loses those historical totals. `~/.claude/usage-data/` serves a different command, `/insights`. Delete that directory and you lose your past `/insights` reports together with the cached analysis data that was used to build them.